The ad copy reference of the ad-manager skill, part of Anthropic's Small Business plugin, argues that ad variants should be distinct bets rather than small rewordings. Its claim is that three headlines differing by a word teach nothing after USD 600 of spend. It also covers the owner who wants only a single ad: Claude is told to give one and say which bet that ad is making.